**Q: Does the Opus 5.5 premium over Sonnet 5.5 apply to cached tokens too? And does it carry straight through to what a coding task costs?**

Yes to the first question, not necessarily to the second. Every Claude Opus 5.5 token price, cache reads included, is twice the matching Claude Sonnet 5.5 price. A more capable model can finish a task with less work, though, which can offset much of that premium.

On Anthropic's SWE-bench Pro subset, Opus 5.5 with its effort level set to `low` cost about 7% more per solved task than Sonnet 5.5 at its default, `high`. The two solved about the same share of tasks, with the difference inside run-to-run noise. Repeat the comparison on your own traffic, priced per completed task, before you choose.